**Where code and conversations go in Claude Code**

Claude Code is a coding agent that runs on the developer's own machine. It reads source files locally and sends the API only those portions that the current task requires in order to generate a response. The repository as a whole is neither indexed nor uploaded.

Training is a separate matter from transmission. Under an organization's Team or Enterprise terms, Anthropic does not train models on users' code or conversations. The exception is an organization that has chosen to provide its data for model improvement, for instance through the Development Partner Program.

Two deliberate actions send a conversation to Anthropic. One is `/feedback`, an alias for `/bug`, which files an issue from the terminal. The other is choosing to share the session transcript after a survey. In both cases the conversation travels with whatever code it contains. Anthropic may use what arrives through `/feedback` to improve its products and services. The built-in `/help` command has a different job: it lists what is available in the current session.

Visibility to colleagues depends on the kind of session. A local session is stored on the machine, organized by project directory, and teammates cannot open it unless its owner shares it, for example with `/export`, which writes the conversation to a file. The user's company may nonetheless be able to review sessions. Cloud sessions follow different rules: those set to Team visibility, and those started from Slack, can be visible to other members of the organization.